`onUserAudioStatusChanged` is the delegate callback that a Zoom Video SDK for Windows application should wait for before it mutes or unmutes audio. The troubleshooting guide in the partner-built Zoom plugin (anthropics/knowledge-work-plugins) attributes the "Cannot mute/unmute" problem to code that tries to control audio before the audio is connected. Inside the callback, the application checks `user->getAudioStatus().isAudioConnected` and changes the mute state only when that value is true.

```cpp
void onUserAudioStatusChanged(...) override {
    if (user->getAudioStatus().isAudioConnected) {
        // Now safe to mute/unmute
    }
}
```